**Clicking a link without locating it in a screenshot**

With Claude's browser use tool, `claude-opus-5-6` can select a link by label instead of finding its position in an image first. If an earlier result contained the line `link "Docs" [ref_1]`, a later `left_click` call can carry this input:

```json
{ "target": { "type": "ref", "ref": "ref_1" } }
```

The label `ref_1` is an element reference. References like it appear in brackets beside elements in the text that your application returns for the `read_page` member.